Claude Enterprise lets portfolio managers and deal partners ask questions in plain English, according to Anthropic's guide "The AI Investment Firm." The guide's examples are "What's my beta-adjusted net in European cyclicals?" and "Which portfolio companies are behind plan this quarter?" Claude answers with context drawn through connectors from the firm's position, portfolio and risk systems, working inside a project scoped to that team.